The bill dropped sharply, but responses arrive no sooner as far as anyone can measure. On the Claude API that result is plausible when the cached prompt is short, since dollars saved and seconds saved are different quantities. A workload that rereads a long prompt on each call is the one to treat for speed, in a set order: cache first, then cut or postpone input the task has no use for. The two levers are called prompt caching and input tokens.